**Q: Our team already uses Claude, and my manager asked me to look at the Claude Marketplace. What can we do there as a customer?**

Anthropic's September 23, 2026 announcement lists three things that customers can do in the Claude Marketplace:

- **Add connectors and plugins.** More than 2,000 were available on the announcement date.
- **Buy agents and products.** You can use a portion of your committed Anthropic spend on Claude-powered software from other companies.
- **Scale with service partners.** You can connect with a consulting partner or system integrator from the Claude Partner Network to build your AI strategy and roll Claude out across your organization.

These three actions match the three kinds of offerings that the Claude Marketplace gathers in one place.